Seeing the word `"complete"` in a reply to an MCP (Model Context Protocol) task poll does not mean the task has finished. In the example flow of SEP-2663 (Tasks Extension, created 2026-04-27, Final; later changes to the protocol are not included), every `tasks/get` reply carries that value, even when `status` is still `"working"` or `"input_required"`. A finished task is shown by `"status": "completed"`. The field that holds `"complete"` is `resultType`, and it holds `"task"` only on the first reply, the `CreateTaskResult` returned for `tools/call`.